Equal lower and upper timestamps are valid in just one case when listing Claude Enterprise local sessions (those run on users' machines) through the Compliance API: the inclusive pair `created_at.gte` and `created_at.lte`. Any combination involving `created_at.gt` or `created_at.lt` needs the upper bound strictly after the lower, and a reversed range fails in every pairing, with 400 Bad Request. Write the values in RFC 3339 form and include the UTC offset, for example `2026-07-01T00:00:00Z`. These rules govern the `created_at` filters of `GET /v1/compliance/apps/sessions/local`.